A key review script at a recipe-sharing site labels every API key with no workspace ID as "default workspace". The developer then notices that an all-workspaces key got the same label.

The script calls the Admin API on API version `2023-06-01`. On that version, an API key's `workspace_id` is `null` both for a key in the Default Workspace and for an all-workspaces key, so that field cannot tell the two apart.

API version `2026-10-21` distinguishes them through the `scope` field, which replaces `workspace_id` in API key list, retrieve and update responses. A key in the Default Workspace has that workspace's real ID in `scope.workspace_id`. An all-workspaces key has `scope: {"type": "organization"}` with no `workspace_id`.

The developer moves to `2026-10-21`, sent with curl as the `anthropic-version` header or by default in newer SDK and `ant` CLI releases, and labels keys from `scope`.